**Q: Our agent keeps notes as files in its mounted memory store. After hearing about 403s on memory, I'm worried we have to redesign that. Do we?**

You can leave it as it is. In Claude Managed Agents (beta, header `managed-agents-2026-04-01`), the memory store restrictions for `limited` cloud sandboxes cover Claude API calls and nothing else. An agent in such a sandbox can still read and write files in the memory stores mounted under `/mnt/memory/`. What it may do with those files is set by each store's access mode. The 403 matters only if sandbox code calls the Claude API, for example to create, update or delete a memory store or a memory, which already fails with any organization's key.